**Q: I've worked with a fair number of Claude plugins, and I like to note which host each one talks to. I have ai.chameleon-smarthome.com written down for Chameleon Control. Is that right?**

Yes, your note is correct. The Chameleon Control plugin in the Claude marketplace includes a connector, also named Chameleon Control, and that connector connects to ai.chameleon-smarthome.com. Because the plugin and the connector have the same name, it helps to record which one you mean: the address belongs to the connector, which is one of the plugin's three components, alongside the `control` skill and the `/project-health` command. The plugin itself is read-only, lets you ask Claude about what you manage in Chameleon Admin, and is for Chameleon customers in the European Union.